Melon, the music charts and recommendations plugin in the Claude marketplace, includes three genre tools and three search tools. The genre tools are `genre_get_main_genres`, `genre_get_sub_genres` and `genre_get_content`. The search tools are `search_content`, `search_get_suggestions` and `search_musicstories`. Searching for songs and playlists using Melon charts and trending keywords is one of the features that the plugin's listing describes.